For a developer set on the Haiku family, no version comparison is needed before compacting a conversation and sending kept thinking blocks back, since only one Haiku model is listed. Platform choice is also open: Amazon Bedrock, Claude Platform on AWS, both hosting options of Microsoft Foundry, Claude Models on Google Cloud (Google managed), and the Claude API all support it, a reach shared by Claude Sonnet 5.5 and Claude Opus 5.5. The Haiku entry for compaction and preserved thinking (a Messages API beta) is Claude Haiku 5.5.